**Q: Why is `processWrapper` showing up on Claude Code's security approval dialog? Is something wrong with our config?**

Nothing is wrong. `processWrapper` (Claude Code v2.1.210 or later) holds the path of a corporate launcher, an executable that Claude Code runs in front of the processes it starts from its own binary, such as the background service and agent view sessions.

Because `processWrapper` is a named setting, delivering it through remote managed settings causes it to be listed on the security approval dialog. It appears there alongside the other settings that run administrator-supplied executables. Expect this entry whenever your organization distributes the launcher path as that key through remote managed settings.